**`thread_` error codes on a resuming request**

An `error_code` that starts with `thread_` can come back when a continue request tries to resume a paused turn on a Claude API message thread with Resumable Messages (beta). Follow the thread error table for message threads. To resume with the full conversation, in a new thread or without `thread`, include:

* `system` and `tools`
* the earlier turns
* the complete blocks
* the same token
* the same beta headers, `message-threads-2026-08-12` and `resumption-2026-10-08`

The limit on fields that can change when resuming applies in a new thread too.